**When the prefix check fails**

The prefix check, which Claude Platform applies to thinking blocks sent back to models with preserved thinking (Claude Opus 5.6, for example), has two kinds of failure condition. First, it fails if `system`, `tools`, or an earlier message changed after Claude produced a thinking block. Second, it fails if a thinking block that sits between other thinking blocks was left out of the request or moved.